**Fewer Microsoft 365 prompts in new Code sessions**

After updating to Claude Desktop 20.12914.0 or later on a third-party (3P) deployment, users may notice that a new Code session calls most write tools of the bundled Microsoft 365 MCP server without asking. Earlier versions prompted before Microsoft 365 write calls in Code sessions. In the newer versions, a safety classifier rules on each of those calls instead, unless `toolPolicy` marks the tool `"ask"`. It applies from the start because new Code sessions open by default in Auto mode.